**`io.modelcontextprotocol/clientCapabilities` and the MCP Tasks extension**

`io.modelcontextprotocol/clientCapabilities` is the `_meta` key where a Model Context Protocol client places its per-request capabilities. Under SEP-2663 (created 2026-04-27), the client lists the Tasks extension there to declare support for it. This follows the updated capabilities form from SEP-2575 (Make MCP Stateless). SEP-2663 is a historical record, so consult the current specification for authoritative requirements.

```json
{
  "params": {
    "_meta": {
      "io.modelcontextprotocol/clientCapabilities": {
        "extensions": {
          "io.modelcontextprotocol/tasks": {}
        }
      }
    }
  }
}
```